# Design note: alerting on Microsoft Purview labels from the Compliance API

**Input.** The Claude Compliance API activity feed (`GET /v1/compliance/activities`) includes `claude_file_text_extracted`, which records that text was extracted from a file a user added and that the file had a Microsoft Purview sensitivity label. The field `purview_sensitivity_labels` is Found, NotApplicable, Unreadable or NotChecked, with `type` values "found", "not_applicable", "unreadable" and "not_checked".

**Alerts are leads.** The label values come from unsigned text inside the file. They are a signal worth alerting on, and they are not proof of how the file is classified. Alert wording should therefore say what the file claims.

**Silence proves nothing.** Labels of some files are not read, so the lack of a record doesn't show that a file is unlabeled.

**No file reference.** The original file is not kept, and the record names no file. A file that is also uploaded has its own upload record.

**Label identity.** Every entry in `labels` has `label_id`, a lowercase GUID. The optional `entra_tenant_id` is the lowercase GUID of the Microsoft Entra tenant the label belongs to. It is null or absent when the file doesn't name exactly one tenant or names something other than a GUID. No two entries share both values, so the pair works as a key within a record. `has_protection` (whether the file says the label encrypts it) and `set_at` (when the file says it was applied, in UTC and whole seconds) are optional as well.

**Completeness.** For type "found", an empty `labels` array means all places where that file type can store a label were read, and the only labels, if any, were marked disabled or removed. A non-empty array is unordered, holds 16 entries at most and may be partial, because part of the file was unreadable, the file names more than 16 labels, or an ID in it is not a GUID.